An instructional designer hears that a children's reading tutor "uses AI" and finds the phrase too vague. For a comparison she is preparing, she needs the actual jobs that the language model performs.

Anthropic's case study lists three ways that Amira Learning uses Claude for reading comprehension in its tutor, Amira. The first is generating comprehension dialogues, in which Amira asks students thoughtful questions about passages they have read, focusing on skills aligned with educational and state standards. The second is content analysis, in which Claude analyzes texts to match specific comprehension skills with appropriate passages. The third is creating instructional content: Claude generates questions, hints and response pathways that maintain pedagogical rigor while ensuring an individualized learning experience.